Nozzle temperature questions on a Claude-powered 3D printer troubleshooting bot score the same week after week. The developer added a temperature chart, then worked examples, then a summary paragraph, and the number never budged.

She is hill-climbing on an eval: run a fixed set of cases, read the failures, change something, run again. In that workflow (`/claude-api hillclimb`), a feature that stays flat no matter what content is added may point to the grader instead of the app. Two causes are worth checking. The rubric, meaning the grading criteria, may be subtly wrong for that one feature. Or the canonical answer, the reference response that outputs are judged against, may have gone stale.

This is called mid-run grader drift. It produces no implausible jump in the score, so waiting for a strange spike will not catch it. The immovable feature is the symptom.